**Q: My script created a Notion page in the wrong place. Can I just send an update that points it at a different parent?**

No. According to the Notion API reference in the notion-api skill of Anthropic's claude-tag-plugins repository, every Notion object has a `parent`, the field that records what the object sits under. You set it once, at creation, and it can't be changed via the API. The body listed for `PATCH /pages/{id}` is `{properties?, archived?, icon?, cover?}`, with no `parent` field, so pick the right parent when you call `POST /pages`. One wrinkle concerns databases: the same reference also lists `parent` among the container-level attributes that `PATCH /databases/{id}` updates.